**Are the console's permissions on self-hosted Claude Managed Agents configured apart from the API's? A teammate sees far fewer sessions than I do.**

They aren't separate: your role determines what the console on your server shows, just as it does in the API. Administrators see everything on the server. People with the `developer` or `user` role see every environment, but only those agents, sessions, vaults, memory stores, and skills that they created under their own sign-in.

An agent or session created with the server API key, like the quickstart's, is visible to administrators alone, which may explain the gap if you're an administrator and your teammate isn't. To open another session, such as one that an application started through the API, select **Sessions** in the sidebar and pick it.